One administrative key for everything is the plan of the operations lead at a kayak-tour booking service, who is moving organization setup into Terraform. In the beta `anthropics/anthropic` Terraform provider on the Claude API, an Admin API key has two limits that change that plan.

The first concerns coverage. Among the main organization types it handles just `anthropic_workspace`, `anthropic_workspace_member` and `anthropic_external_key`. It doesn't cover `anthropic_service_account`, `anthropic_workspace_service_account`, `anthropic_federation_issuer`, `anthropic_federation_rule` or `anthropic_federation_rule_workspace`. Those call for a credential with the `org:admin` scope: an `ant auth login` with `--scope org:admin` by an organization admin, or in a pipeline a federation rule with that scope.

The second concerns the provider block, which can't set `workspace_id` while it uses an Admin API key. The allowance for API keys without a workspace scope, available from provider 0.2.0, excludes Admin API keys.